**Reading the current text of one agent memory**

A developer reviewing what an agent has remembered needs the complete, current text of a single memory. Memory stores in Claude Managed Agents (beta) hold information that persists between sessions, and fetching one memory by ID returns its whole content as of the newest version. Older states come from the version endpoints instead. The HTTP request is `GET /v1/memory_stores/{memory_store_id}/memories/{memory_id}`, which the Python SDK exposes as `memories.retrieve`, shown here with the IDs of a memory `mem` and its `store`:

```python
current = client.beta.memory_stores.memories.retrieve(mem.id, memory_store_id=store.id)
print(current.content)
```